To find out which workshop parts are on, a learner looks at the chat panel of the dashboard, launched with `streamlit run app.py`. The agent, meanwhile, has the log available inside its container, mounted at the path `/mnt/session/uploads/app.log`. Both details are listed among the useful facts in AGENTS.md for Anthropic's Claude Managed Agents workshop "Ship Your First Managed Agent".